**The rubric is the thing doing the checking, so why would it need checking itself?** One criterion in my Claude app's eval says an answer is correct only if it mentions a particular field in our API's response.

Because a rubric is text too, and it is as prone to hallucination as any other generated text. A criterion of the form "the API returns field X" asserts a fact that can be checked, and the fact may be wrong. If that field doesn't exist, the judge will mark accurate answers down and reward ones that repeat the error. Before baking such a criterion into the eval, verify the claim against the docs or the code. Do this for every criterion that states something checkable.